An amateur astronomer asks a telescope-planning app which nebulae to target tonight, gets a full answer, and asks a follow-up. The follow-up request fails with a 404 error and the code `thread_not_found`. The app uses message threads, the Claude API beta (header `message-threads-2026-08-12`) that holds a conversation on the server so that each request carries only new messages and the previous response `id`. It also uses server-side fallback, which lets another model answer in place of the requested one.

The two features meet at one rule: a thread keeps one model. When a fallback model writes a response, the app receives it like any other, but the API does not store that turn. Its `id` therefore can't serve as `previous_message_id`. The app has to send the whole conversation, that answer included, in a new request with `"thread": {"type": "create"}`.